**I passed a file policy, so uploads should work now, right? They don't.**

A file policy is one of four pieces. In the beta browser toolset for the Python and TypeScript SDKs, you also need a driver class that implements `file_upload`, a config that enables the member (it's off by default), and a `confirm` callable, which `file_upload` requires. The callable returns true to run a call and false to refuse it.

```typescript
import { BetaNodeFilePolicy } from "@anthropic-ai/sdk/helpers/beta/toolsets/node";

// MyBrowser, backend, confirm and urlPolicy are your own code
const browser = new MyBrowser(backend, {
  configs: { file_upload: { enabled: true } },
  confirm,
  urlPolicy,
  filePolicy: new BetaNodeFilePolicy({
    uploadRoots: ["/task/uploads"],
    downloadDir: "/task/downloads",
    exposeDownloadPaths: false
  })
});
```

Python spells these `configs={"file_upload": {"enabled": True}}`, `confirm` and `file_policy`. Give the policy one upload directory that holds only the task's files.